**Metrics hygiene in a Claude eval**

Metrics hygiene is the part of an eval audit that checks how cost and latency are measured for a Claude application. It has two demands. Every performance metric should describe the model under test and not the rig that runs the eval. Performance should also appear next to quality for each variant, with absolute numbers first. The reason is that pass rate alone rarely settles what the developer wants to know, which is what quality is available at what cost and what latency. Shown together, the quality-vs-cost and quality-vs-latency trade-offs become visible instead of implied.